**Removing a project document for compliance purposes**

Deleting a project document for compliance purposes is done in the Claude Compliance API by sending a `DELETE` request to that document's path, with its identifier in place of `{document_id}`.

```
DELETE /v1/compliance/apps/projects/documents/{document_id}
```

Among the API's three project document endpoints, the other two are `GET` requests that read content or metadata. This one, titled "Delete project document", is the operation that removes the document.